**`{connector_id}` and `{directory_connector_id}` in Connectors API paths**

`{connector_id}` and `{directory_connector_id}` are two different path placeholders in the Admin API's Connectors API, a beta for Claude Enterprise organizations. The first takes a connector's `id`, as in `GET /v1/organizations/connectors/{connector_id}`. The second takes the `directory_connector.id` of a request or block, as in `GET /v1/organizations/connector_requests/{directory_connector_id}`. Any entry that names a member carries that member's user ID, name, and email address.